**Finishing the action in progress can overshoot the allowance**

Claude Sonnet 5.5 is midway through an action when its token countdown for the loop runs out. It might complete the action anyway, because stopping there would cause more disruption than continuing. Such occasional overruns are possible on models that support this beta Messages API feature, since the API treats the number as advice. Where cost or latency needs a firm bound, a reasonable `max_tokens` supplies the enforced ceiling, while the advisory figure, `task_budget` (header `task-budgets-2026-03-13`), serves as the pacing target.